# Why the Claude Office Add-in Keeps Its History Across Reinstalls

The Claude Office add-in keeps a user's chat history, uploaded skills, MCP registrations, memory and settings in browser storage on that user's own machine. Anthropic does not back this data up and cannot restore it into the add-in. The `export-data` command of the `claude-for-msft-365-install` plugin, in Anthropic's anthropics/financial-services GitHub repository, covers copying the data before a machine is rebuilt, and it also explains why many routine changes leave it untouched.

The explanation begins with the manifest, the XML file Office reads to load an add-in. A manifest is a pointer, not a container. It carries an `<Id>`, a `<Version>` and a `<SourceLocation>` URL, and it holds no data. Office opens that URL in an embedded browser, which is WKWebView on macOS and WebView2 on Windows. Ordinary web rules then apply: the browser assigns IndexedDB storage to the page's origin, meaning `scheme://host:port`, exactly as Chrome or Safari would.

The add-in ID therefore plays no part in finding the data and appears nowhere in the storage path. A pilot manifest and a production manifest with different `<Id>`s that both point at `https://pivot.claude.ai` read one shared store, because their origin is identical. Deleting a manifest resembles deleting a bookmark, which leaves the site's cookies where they were.

As long as the origin and the browser profile holding the data stay the same, history survives each of these with no action needed:

- replacing the manifest with a new one
- deleting the manifest, or uninstalling and reinstalling the add-in
- switching between a sideloaded manifest and the store listing
- bumping the version, or issuing a fresh `<Id>` to get around the Admin Center cache